**Which checks rule out a bid first**

Bonding and past performance thresholds are what usually stop a contractor's bid, while geography and eligibility are what usually stop a nonprofit's application. Since the type of organization decides which checks end a bid soonest, that type should be known when the organization's profile is put together. Anthropic's Small Business plugin sets out this contrast in its grant-rfp-writer skill, as the way the go/no-go (pursue or pass) decision varies.